**Q: File IDs starting with `local_` in Claude for M365 upload spans. Meaning?**

The file stayed in the add-in. On a `file.upload` span, which the add-in sends to a custom OpenTelemetry collector once per uploaded file, `file.upload.file_id` takes one of three forms:

- the Anthropic Files API identifier
- `local_` followed by a random UUID, when the file stays in the add-in instead
- absent, when the upload fails

The same span carries `file.upload.size_bytes` (file size), `file.upload.mime_type` (MIME type) and `file.upload.success` (a Boolean). Custom collectors for Claude for Excel, PowerPoint, Word and Outlook are available to Claude Enterprise organizations and to direct-provider deployments on Amazon Bedrock, Google Cloud Vertex AI, Microsoft Foundry, or an LLM gateway.